# Glossary for reading advisor tool usage reports

These terms appear in Messages API responses that use the advisor tool (type `advisor_20260301`), a beta feature enabled with the `advisor-tool-2026-03-01` header.

**Executor.** The faster, lower-cost model that handles the request and writes the final output.

**Advisor.** The higher-intelligence model that the executor consults mid-generation. Each consultation is a separate sub-inference with its own price.

**`usage.iterations[]`.** The per-iteration breakdown, and the right input for cost-tracking logic. Every entry carries `type`, `input_tokens`, `cache_read_input_tokens`, `cache_creation_input_tokens` and `output_tokens`.

**`"message"` iteration.** An executor pass, billed at the executor model's rates.

**`"advisor_message"` iteration.** An advisor pass, billed at the advisor model's rates. This kind of entry adds a `model` field, such as `"model": "claude-opus-5-6"`.

**Top-level `usage` fields.** Sums over the executor iterations only. If two executor passes read 412 and 1,348 input tokens and wrote 89 and 442 output tokens, the top level shows 1,760 and 531. An advisor pass between them with 823 input and 1,612 output tokens changes neither figure. The summed `input_tokens` is bigger than any one prompt, since each later pass re-sends the growing conversation, earlier output included.

**Stable prefix.** The part of the advisor's prompt that repeats from call to call. Call N receives the prompt of call N-1 with one segment added at the end.

**Delta.** That added segment. When `caching` is set on the tool definition, each advisor call writes a cache entry, and the following call reads up to that point and pays only for the delta. The evidence is a non-zero `cache_read_input_tokens` on the second and later `advisor_message` iterations.